"Which numbers count as good enough?" asks an analyst who has re-predicted a set of designed binder–target complexes with Boltz and must mark up the spreadsheet. Anthropic's binder-gauntlet skill gives literature pass marks in check A1, its independent re-prediction step:

- interface pAE, an interface confidence measure, < 10;
- DockQ, a score of agreement with the designed pose, ≥ 0.49 for "medium" and ≥ 0.23 for "acceptable";
- binder Cα RMSD to the design ≲ 2 Å.

One condition affects her directly. The pAE < 10 mark is calibrated for AF2 initial-guess. For other predictors, Boltz included, the skill says to report the value beside the values of the controls rather than apply 10 as a pass line. Her table should therefore show each design's Boltz interface pAE next to those of the positive and negative controls run through the same protocol.